**Permissions look perfect, root-owned and `755`, but the Helper script still never runs for one team. Their Claude Code managed settings include `AWS_PROFILE`. Could that matter?**

Yes, that setting is enough to prevent it. The **Helper script** from the Enterprise Admin Console's **Connection** page doesn't run on a computer whose Claude Code managed settings set a credential for your organization's cloud provider, and `AWS_PROFILE` is an example of such a credential.

This rule is separate from the file checks that Claude Code in the terminal makes before running the script, so correct ownership and mode don't override it. A developer on that team can run `/status` in Claude Code to see why the script didn't run.